**Time ran short on our Claude API latency search and one kept change was never removed to measure its share. Should I pay for another eval run so the hand-over is complete?**

Don't bill anything just to fill in the report. Give that change's own measured ratio in place of its share, and label it as such.

The rest of the hand-over puts the two results, their ties and the baseline (your current setup) side by side, showing seconds at the chosen percentile, the second wait if there is one, quality, cost per task and the number of full passes. Under each result, list every kept change's share: how seconds, quality and cost per task moved when it alone was removed.